To let infrastructure favor urgent tool calls, a Model Context Protocol (MCP) server can expose a priority argument as an HTTP header. The mechanism is the `x-mcp-header` schema annotation from SEP-2243 (created 2026-02-04, Final, kept as a historical record of the accepted design), which covers the Streamable HTTP transport. With the definition below, a `tools/call` that passes `"priority": "high"` travels with `Mcp-Method: tools/call`, `Mcp-Name: generate_report` and `Mcp-Param-Priority: high`.

```json
{
  "name": "generate_report",
  "description": "Generate a complex report",
  "inputSchema": {
    "type": "object",
    "properties": {
      "report_type": {
        "type": "string",
        "description": "Type of report to generate"
      },
      "priority": {
        "type": "string",
        "description": "Request priority: low, normal, or high",
        "x-mcp-header": "Priority"
      }
    },
    "required": ["report_type"]
  }
}
```